Sales managers at a used-car dealership review transcripts of the website chat, and the developer added a marker for each tool the assistant ran. Inventory lookups show up, yet internet searches never do. The filter matches only content blocks of type `tool_use`.

In a Messages API stream, a web search call has its own block type, `server_tool_use`, with `"name":"web_search"`. Anthropic's example on Claude Opus 5.6 opens it like this:

```sse
event: content_block_start
data: {"type":"content_block_start","index":1,"content_block":{"type":"server_tool_use","id":"srvtoolu_014hJH82Qum7Td6UV8gDXThB","name":"web_search","input":{}}}
```

The following block, of type `web_search_tool_result`, holds the results and carries `"tool_use_id":"srvtoolu_014hJH82Qum7Td6UV8gDXThB"`, the same value as the call's `id`. The transcript viewer should accept `server_tool_use` blocks in its filter, store each `id`, and attach a result block to the call whose `id` equals that block's `tool_use_id`.